Calling `init()` before `join()` is the remedy when the Zoom Meeting SDK for Web reports that a meeting has not been initialized, a condition returned as code `2`, MEETING_NOT_INIT. A general function error calls for a look at the parameters and at the state of the SDK, and it arrives as code `1`, FAIL. A function that was invoked successfully yields `0`, SUCCESS. These meanings come from the error-code reference in the Zoom plugin, a Claude plugin in Anthropic's knowledge-work-plugins repository.